Hooks, in Anthropic's AI-native SDLC playbook, are the deterministic layer behind skills, which are only an advisory control. A hook runs on each action that matches it. Because most of Claude's actions during implementation are file edits and shell commands, the playbook says the build phase is where hooks can end up firing most often. It lists three things build-phase hooks can do: block edits to protected paths such as generated classes or a frozen package, run the formatter and linter after file edits so drift never accumulates, and keep credentials out of the diff.